File paths, Google Drive links and IP-management record IDs are all accepted ways to hand documents to Anthropic's IP Counsel (ip-legal) plugin during setup. The materials requested are the practice's enforcement playbook, its open source policy, its brand guidelines, any cease-and-desist templates, and a portfolio list or IP management export. Asking for these is one of the steps that the plugin's `cold-start-interview` skill assigns to Claude.